**Returning found documents after Claude asks for a search**

Once Claude calls a tool that searches an app's documents, the app has to run the search and get the findings back to Claude. It does so by appending a new user message and sending the conversation to the Claude API again. Every document found is wrapped in its own `search_result` block, which holds the document's text, title and source. All of those blocks go inside a `tool_result`. Nothing may sit beside them in that `tool_result`, so a line of text such as a note about the search is not allowed there.